The `user_location` object on the Claude API web search tool tailors search results to a user's location. Its `type` has one permitted value, `approximate`. Beyond that, it must contain at least one of four fields: `city`, `region` (a region or state), `country` or `timezone`. All four can be given together:

```json
"user_location": {
  "type": "approximate",
  "city": "San Francisco",
  "region": "California",
  "country": "US",
  "timezone": "America/Los_Angeles"
}
```